Hoping for a small export, a developer at a real estate agency tries to pull only the cloud conversations that began in the browser extension. She also adds a cleanup step that drops a record when it overlaps with another.

Neither step works for Claude in Chrome data in the Compliance API, whose session endpoints serve Claude Enterprise organizations. Remote sessions and chats have no field that marks them as Claude in Chrome conversations. A complete export must retrieve every remote session whose `product_surface` is `cowork_remote` (Cowork running in the cloud) and every chat from the chat endpoints.

The cleanup step has to go as well. A chat can continue in a remote session, so overlap is expected, and each record can hold content that the other lacks. She should store both.